**I allow a broad wildcard in Claude Code's sandbox, but one host under it must stay off limits. If a host is both allowed and denied, which wins?**

The denial wins. `sandbox.network.deniedDomains` blocks domains for outbound traffic from sandboxed commands, and a denied domain stays blocked even when an entry in `allowedDomains`, the pre-approval list, matches it too.

```json
{
  "sandbox": {
    "network": {
      "deniedDomains": ["sensitive.cloud.example.com"]
    }
  }
}
```

The value is an array of strings, each a domain, wildcard pattern, or IP literal with an optional `:port` suffix, written in the same wildcard, port, and IPv6 syntax as `allowedDomains`. You can set it in any Claude Code settings file (user, project, local, or managed), and it is unset by default.